**Checklist, please: what does running SDK and API OpenTelemetry tracing together on Claude Platform require?**

Two setups and one permission:

1. **SDK setup in code:** install the Anthropic SDK and register a tracer provider.
2. **API setup:** add a destination in the Claude Console or with the Admin API.
3. **Admin permission:** SDK tracing by itself needs none, but the combined setup requires Admin.

Neither setup stands in for the other, so do both. The resulting coverage is any client, including the OpenAI SDK, and a request's SDK and API spans appear in one trace. The combination is supported on the Claude API, Claude Platform on AWS, and Claude Models on Google Cloud (Anthropic managed).